One member disappearing from a Claude Enterprise organization while a new member appears for the same person under a different address is expected behavior under SCIM provisioning, the feature that follows the identity provider's directory. The record tied to the previous address gets removed, and a fresh record is made for the new one. The cause is updating the member's email.